**Q: Out of the box, can an ip-legal skill working on one client's matter look into another matter's folder?**

By default, no. The ip-legal plugin in Anthropic's claude-for-legal repository keeps a `Cross-matter context:` flag in its practice-level CLAUDE.md, the practice profile file, and the flag's default value is `off`. The matter-workspace skill states that while it is `off`, a skill working in matter A never reads files in `matters/B/` for any other `B`. For example, with `novacorp-fto` active, the files in `matters/zenith-dmca/` are not read. The skill calls this rule "the confidentiality guarantee the setting exists to provide."